# Worked example: deciding a claim with Opus 5.5 and three Haiku 5.5 subagents

An insurance agent built on the Claude Messages API has to decide a claim. An underwriting manual's fraud score turns on three facts in the claim record:

1. How many days passed between the loss and the report, and is a reason for the delay on file?
2. How many prior claims fell in the 36 months before the loss date?
3. Was a police report filed?

The Claude Cookbook's latency optimization guide (November 2, 2026) ran this task two ways, with every request at low effort.

**One agent.** Opus 5.5 answered each question in turn in its own conversation and then decided. The three lookups happened in sequence, so their times added up before the decision could start.

**Subagents.** Each question went to a Haiku 5.5 subagent, which is faster and cheaper than Opus 5.5. On the Messages API a subagent is an ordinary request with a separate `messages` array, and it knows what that request gives it. None of the three questions depends on another, so the requests were sent side by side, and a batch like that finishes when its slowest member does. Opus 5.5 then decided from the three answers.

**Who gets which context.** The underwriting manual went to Opus 5.5 alone. The subagents were looking up facts and had no use for it.

**Checking accuracy.** Answers were checked to make sure accuracy didn't degrade. For this claim the fraud score comes to 4, and a score of 3 to 5 means supervisor review, so each decision was compared with `DECISION: SUPERVISOR`.